**Limiting Claude models and effort levels by role**

A Claude Enterprise organization that wants some members restricted to certain Claude models, or held to a maximum effort level on a given model, can do this through custom roles. The same place lets it choose the model and effort level that a role gets by default. These choices reach members with the "Custom" role, not those with the User, Admin, or Owner roles. All four settings are on the role editor's Models tab.